**invoice-chase: matching Airwallex invoices to the ledger**

The invoice-chase skill in Anthropic's small-business plugin notes that Airwallex numbers its invoices itself, in the style `INV-XXXX-0002`, and that these numbers do not match a ledger invoice. The ledger invoice number stored in each invoice's `metadata` does match, so the skill tells Claude to match on `metadata` first. When an invoice has no `metadata`, which is often true of subscription-generated invoices, Claude is to resolve `billing_customer_id` with `retrieve_billing_customer` and match on customer plus amount plus due date.